Two Sentry OAuth grants exist in the Sentry autofix quickstart from anthropics/claude-quickstarts, and they serve different users. Claude Code's Sentry plugin credential serves the setup conversation. A second grant, which `npm run sentry-login` saves to the Claude Managed Agents vault, serves the sessions that webhooks start. The project's CLAUDE.md has Claude explain this split before the second sign-in, and it sets two prohibitions: never inspect or copy Claude Code's credential storage, and never put a Sentry API token in `.env`, a shell variable or the agent prompt.